`role_ids` is a read-only attribute, of type List of String, on the `anthropic_rbac_group` resource in the Anthropic Terraform provider. It contains the IDs of the RBAC (role-based access control) Roles attached to the RBAC Group. The attribute cannot be used to attach roles: role attachment is managed in the admin settings and is read-only on this API.